A nursing student has ten minutes between classes and no interest in scrolling through every purchase. He wants the short overview of his card, his deferred payments, his investments, his digital coins and his rewards, and wonders whether a connection to Claude covers them.

On the Claude marketplace, the OnePay integration lists five tools (named functions that come with the integration) whose names end in `_summary`:

```
get_credit_card_summary
get_pay_later_summary
get_invest_summary
get_crypto_summary
get_rewards_summary
```

Four of the names match OnePay account types: Credit Card, Pay Later, Invest, and Crypto. The fifth names rewards. Banking appears in the tool list under `get_banking_transactions`, and the listing's description says that users can view Banking balances too. To use the integration, the student selects "Add to Claude" at claude.com/marketplace/plugins/onepay and connects Claude to OnePay.